**Tracking which ad-copy guidelines are live**

A community radio network keeps its sponsor-message guidelines as a folder of files that an agent uses. The developer logs each revision in a spreadsheet, and suspects that a producer once uploaded an edit directly.

The Anthropic Terraform provider already does this tracking through `anthropic_skill`, which publishes a folder of files as a skill. Every apply that changes one of the files publishes a new version, and the `latest_version_id` attribute shows the newest.

A direct upload also surfaces. When someone publishes a version outside Terraform, the next plan displays the warning "Skill changed outside Terraform". The plan can't show what differs in the files. It proposes to publish the declared files as a new version, and the next apply does so. To keep the producer's edit, get it into the declared files before applying.